**Code execution containers: isolation and scope**

Code execution containers, the sandboxes where the Claude API code execution tool runs Claude's commands, have three boundaries concerning isolation and scope. Each container is fully isolated from the host system and from other containers. File access is limited to the workspace directory only. Containers are also scoped to the workspace of the request, in the same way that the Files API is scoped.